The Amendment Tracer and the Escalation Router are named agents in the `commercial-legal` plugin of Anthropic's Claude for Legal repository. The Amendment Tracer follows how a contract has changed across its base agreement and every amendment. The Escalation Router sends a contract issue to the right approver and drafts the ask. Their output is a draft that an attorney reviews. Each agent has its own command, in that order:

```
/commercial-legal:amendment-history
/commercial-legal:escalation-flagger
```